# Troubleshooting file diffs after Bash commands in Claude Code

Claude Code v2.1.269 or later can record which files in a Git repository changed while a Bash command ran. When recording is active, the terminal shows their diff after the command, and PostToolUse Bash hooks (hooks that run after a Bash tool call) receive the list of changed files. The Boolean setting `bashEditDiffEnabled` controls this.

## Symptom: no diff appears

*Check the permission mode.* With the key unset, which is the default, Claude Code records changes in auto mode and `bypassPermissions` mode when it directs Claude to edit files through Bash. To get recording in every permission mode, set the key to `true`:

```json
{
  "bashEditDiffEnabled": true
}
```

*Check which file holds the `true`.* It counts only in user settings (`~/.claude/settings.json`), JSON passed with `--settings`, or managed settings. Placing it in a repository's `.claude/settings.json` or `.claude/settings.local.json` does not turn recording on.

*Look for a `false` in the repository.* Either repository file can switch recording off with `false`, unless a file with higher precedence sets `true`.

*Check the environment.* `CLAUDE_CODE_BASH_EDIT_DIFF` takes precedence over the key for one session, so a session started with that variable follows the variable.

## Symptom: the diff lists a file the command never touched

This is expected behavior. The record covers what changed during the command, and an edit made in that window by another program or by another Bash call can land in the list too. A hook that consumes the list should not assume the command caused every entry.